**Hotel guests waiting on a blank screen**

Guests at a lobby kiosk type a question about checkout times and wait longer than they like for the first word. The kiosk calls Claude Sonnet 5.5 on the Claude API with no effort level set, so it runs at the default, `high`. Effort controls how much the model thinks, and higher effort means a longer wait before the reply starts.

The starting points for Claude Sonnet 5.5 depend on the workload:

- Chat and other latency-sensitive work, such as this kiosk: start at `medium` or `low`.
- Agentic coding and multistep tool use: start at `medium` for well-specified tasks, and move to `high` for harder or longer ones.
- Work that is neither agentic nor latency-sensitive: start at `high`.

For the kiosk, the developer tries `medium` or `low`, reviews the answers, and raises effort if quality needs it.